**Startup probes compared across the three egress modes**

*Quick one: self-hosted Claude Managed Agents, Kubernetes. Same startup probes in every egress mode?*

No. Each sandbox pod tries addresses that should be blocked and refuses to start if it connects to one, but the list depends on `egress.mode` in `cma-values.yaml`, the setting that controls what sandboxes can reach.

| Tested destination | `closed` | `gateway` | `publicInternet` |
| --- | --- | --- | --- |
| Cluster's API Service | Yes | Yes | Yes |
| Cloud metadata services | Yes | Yes | Yes |
| Internet, node DNS and cloud DNS addresses | Yes | Yes | No |
| Cluster DNS | Yes | No | No |

Cluster DNS here means the servers in the pod's `/etc/resolv.conf`, tested on TCP port 53.